The Claude Tag analytics page at `claude.ai/analytics/claude-tag` reports spend for Claude in Slack, and it is open to anyone who has permission to view the organization's Analytics dashboard. It contains no controls. Changing a spend limit, which caps how much of the organization's usage balance Claude Tag can draw each billing period, happens on the usage page at `claude.ai/admin-settings/usage/claude-tag`. Each of the two pages links to the other.